**Adding or swapping a cancellation signal on an existing tool runner (Anthropic TypeScript SDK)**

Sometimes the `AbortController` is not available until after the beta tool runner has been built, or a different controller should take over. The second argument of `toolRunner()` is one place to supply an `AbortSignal`, but a runner that already exists can get a new or replacement signal through its `setRequestOptions` method. In this example `weatherTool` is a runnable tool.

```ts
const runner = anthropic.beta.messages.toolRunner({
  model: 'claude-sonnet-5-6',
  max_tokens: 1000,
  messages: [{ role: 'user', content: 'What is the weather in San Francisco?' }],
  tools: [weatherTool],
});

const controller = new AbortController();
runner.setRequestOptions({ signal: controller.signal });
```